Over 150,000 students in Sub-Saharan Africa is the reach that Anthropic's customer case study reports for two education tools built with Claude. Ghana, Sierra Leone, Nigeria, Kenya and Rwanda are listed as countries where a large number of students used the virtual math tutor, Rori. On the teaching side, educators gained 24/7 access to curriculum support and subject matter expertise. The organization credited with these results is Rising Academies, maker of Rori and of the teacher tool Tari.